An on-call engineer at a streaming service, Rosa, notices that one team's traces have stopped appearing in a monitoring tool. She wants to see which teams are on the export's list and which were added most recently.

List Telemetry Destination Workspaces in the Claude API answers that. A telemetry destination is an OpenTelemetry destination registered for the organization, and an `include` or `exclude` destination keeps a workspace list. The call is:

```
GET /v1/organizations/telemetry_destinations/{destination_id}/workspaces
```

It returns the workspaces on that destination's list with the newest entry first, so the latest additions appear at the top. Rosa needs this endpoint because the list isn't included in the destination object she gets from retrieving the destination.